Birdwatchers using a species-identification app see the first answer of an outing appear gradually. After the app reconnects, every later answer arrives as one finished block. The code has two functions that open the stream, and only the startup one asks for incremental text.

That incremental text is the live previews feature of Claude Managed Agents (beta), requested through the `event_deltas[]` query parameter. The opt-in belongs to a single stream connection, and the session does not remember it. A connection opened without the parameter still receives the buffered `agent.message` events, which are emitted after the model request finishes, but never the preview events `event_start` and `event_delta`. Both functions need the argument, shown here in the Python SDK:

```python
stream = client.beta.sessions.events.stream(
    session_id=session.id,
    event_deltas=["agent.message"],
)
```

If previews are still missing after that, the turn ran on a different thread.